An operations analyst's report keeps coming up short, because his script reads only the first batch of a busy executive's Zoom calendar. He needs to keep asking until nothing is left.

The partner-built Zoom plugin in anthropics/knowledge-work-plugins shows how in its Node.js function `listAllMeetings(accessToken, userId = 'me')`. It loops over `GET /v2/users/${userId}/meetings`, building the query on each pass:

```javascript
const params = new URLSearchParams({
  type: 'scheduled',
  page_size: 300,
  ...(nextPageToken && { next_page_token: nextPageToken })
});
```

After each response it collects the results and checks for another page:

```javascript
allMeetings = allMeetings.concat(data.meetings);

nextPageToken = data.next_page_token;
if (!nextPageToken) break;
```

The `next_page_token` in a response is sent back as a query parameter on the next request. The first request omits it, since `nextPageToken` starts as an empty string, and an empty token in a response ends the loop.